In `confirm`, the approval callable of the beta browser toolset in Anthropic's Python and TypeScript SDKs, a question put to a person should include three things: the member (the action Claude is calling), the URL of the page, and the input of the call. Before displaying the URL and the input, escape every character that falls outside printable ASCII. Both values can contain text that came from the webpage, so they need escaping before they appear in your prompt.